**I finished the five-step RAG build from the Claude API course and it answered my test question nicely. So I'm done, right?**

Only for basic cases. The retrieval-augmented generation (RAG) implementation in Claude Academy's "Building with the Claude API" course chunks text by section, embeds each chunk, stores the embeddings in a vector store, embeds the question, and searches for the closest chunks. That design works well on basic cases, but there are scenarios where it doesn't perform as expected.

The course treats this version as a starting point. Its later lessons explore improvements meant to make the RAG system more robust and accurate.